**A different service, not a faster one**

Real-time coverage and expanded capability are what clients of one media agency received after its Claude Cowork rollout, which Anthropic's case study characterizes as a different service rather than a faster one. Inside the agency, client reporting was among the work that gained depth and consistency, and strategists moved their hours from mechanical assembly to judgement, prioritization and client strategy. That account of the internal gains comes from Dan Gilbert, Global CEO of Brainlabs.